**A coworker insists our onboarding stack has to be split: workspace in one Terraform root, Claude agents in another. Seems like overkill?**

Your coworker is right, if the workspace is new. Anthropic's Terraform provider (beta) signs in before it plans, and the credential it signs in with decides the workspace. A workspace that the same `terraform apply` is about to create can't be the one that credential acts in, so one apply can't both create it and manage Managed Agents resources inside it.

Let the first configuration create the workspace. Run the second with a credential for that new workspace, and set `workspace_id` in its provider block:

```hcl
provider "anthropic" {
  organization_id = var.organization_id
  workspace_id    = var.workspace_id
}
```

With both variables declared, the provider stops if the credential acts anywhere else.